**A comparison table of Claude models has a "Default effort" column, and I'm not sure how to read it. Does Claude Opus 4.6 even accept that setting?**

Yes, Claude Opus 4.6 supports the effort parameter. Effort is the control that steers adaptive thinking, the mode in which the model decides how much to think. The column tells you two things. When a value appears, that is the level the Claude API applies by default, and for Claude Opus 4.6 the value is `high`. When a model has no value in that column of Anthropic's comparison tables, the model does not support the effort parameter at all. So an empty cell means "unsupported," not "no preset level." The listed default describes the Claude API specifically.